**Speaking to Claude during a Claude Code session**

Someone who wants to speak with Claude while working in Claude Code can do so on web and desktop. Four plans have access to this voice feature while it is in beta: Pro, Max, Ultra, and Team. To begin the voice conversation, the user goes to a Claude Code session and selects the option named Talk to Claude.